Teachers using an essay-feedback tool sometimes report that "it failed around ten o'clock." The tool's Go backend logs only a timestamp and the word "error", so the developer cannot tell which Claude API call went wrong or what status came back.

Two fields on the Claude API Go SDK's error type fill that gap. `*anthropic.Error`, returned for every non-2xx response, has `StatusCode`, which holds the HTTP status, and `RequestID`. Neither is reachable on the plain `err` value; the code first unwraps it with `errors.As`, then reads `apierr.StatusCode` and `apierr.RequestID`:

```go
_, err := client.Messages.New(ctx, params)
if err != nil {
    var apierr *anthropic.Error
    if errors.As(err, &apierr) {
        log.Println("claude call failed", apierr.StatusCode, apierr.RequestID)
    }
}
```

If `errors.As` does not match, the failure was a transport-level one, and there is no `apierr` to read these fields from.